**Q: Before I remove a Slack channel from Claude Tag, I have to strip out its plugins, skills, and channel managers, right?**

You don't need that step. A channel's plugins, skills, and channel managers don't stop a removal in the Claude Tag API, which is in beta and available to Claude Enterprise organizations only.

The cases in which a removal request removes nothing are different ones. Claude being on usually returns `400` with `slack_channel_enabled`. A group direct message returns `400` with no `error_code`, as does a channel with certain settings that an organization owner manages in claude.ai, such as a restricted runner pool. A `503` means that the API couldn't read the settings it needs to check whether Claude is on.